# How to run the Postgres session store tests locally

The Claude Agent SDK for Python repository includes reference `SessionStore` adapters for S3, Redis and Postgres. A `SessionStore` keeps session transcripts in a backend, and these adapters are unpackaged example code, not maintained for production use. The S3 and Redis unit tests use in-process mocks, `moto` and `fakeredis`. Postgres has no comparable in-process mock, so the tests for `PostgresSessionStore` are live-only and need a real server.

**Step 1: install the optional dependencies.**

```bash
pip install -e '.[dev,examples]'
```

**Step 2: start a Postgres server.**

```bash
docker run -d -p 5432:5432 -e POSTGRES_PASSWORD=postgres postgres:16-alpine
```

**Step 3: run the test module with the connection URL set.**

```bash
SESSION_STORE_POSTGRES_URL=postgresql://postgres:postgres@localhost:5432/postgres \
    pytest tests/test_example_postgres_session_store.py -v
```

**Step 4: check that the tests actually ran.** Without the `SESSION_STORE_POSTGRES_URL` environment variable, the module skips automatically. A run that reports only skips has not exercised the adapter against Postgres at all.

No manual cleanup of test data follows. Every run creates a table with a random suffix in its name and issues a `DROP` for it on teardown, which leaves the target database clean. The same container can therefore serve repeated runs without test tables accumulating in it.